Fibtec DocuGen is a plugin listed in the Claude marketplace for use with Claude Code. It lets a DocuGen user check two kinds of information from inside Claude Code. The first is the user's DocuGen credit. The second is information about the user's documentation sessions, namely their status and their delivery facts. The plugin is read-only, so these checks report information without starting sessions or spending anything.